Back-end polling, where a desktop, CLI or mobile app keeps asking your server for a sign-in result, is unsafe with Sign in with Claude (beta). A matching `state`, the value that ties a callback to its request, doesn't show who approved. An attacker can start a sign-in, send the link to a victim and be signed in as that victim after approval. The safe design keeps everything on the starting device: the app creates `state`, `nonce` and the code verifier, opens the authorization URL in a browser, receives the callback, and checks `state` and `iss` (the issuer).